**Planning for how Inference hooks behave at runtime**

An HTTP `413` reply counts as a failure. Starting 3 minutes after a circuit breaker trip, Anthropic sends background test requests at most about once per minute, provided no Inference hooks setting has changed since the trip. Each test is a prompt, so even a server that handles only files must answer it. Behavior like this is why a developer writing an AI security server, the service that returns allow or deny verdicts for a Claude Enterprise organization, accounts for operational semantics in addition to signature verification and the request and verdict schemas.